Lost-and-found posts on a neighborhood board always say what went missing, but only some mention a reward. The PHP developer, who has Claude turn posts into records, wonders where to list which values are mandatory.

No separate list is needed. In structured outputs models for the Claude PHP SDK, which are PHP 8 classes implementing `StructuredOutputModel`, nullability decides it. A nullable property, written `?type`, becomes an optional field in the JSON schema, and every non-nullable property becomes a required field.

```php
use Anthropic\Lib\Concerns\StructuredOutputModelTrait;
use Anthropic\Lib\Contracts\StructuredOutputModel;

class LostItem implements StructuredOutputModel
{
    use StructuredOutputModelTrait;

    public string $item;
    public ?float $reward;
}
```

In this model `item` is required and `reward` is optional. Dropping the question mark would make `reward` required too.